A nursing lecturer wants Claude to show how the research on simulation training divides into camps. Her first idea is to type out a list of titles from memory, and she wonders whether that will do.

To map a literature review, Claude needs the papers themselves or a consolidated notes file, such as a PDF of paper notes, attached to the conversation. How much she supplies matters. The more of each paper Claude can see, including the abstract, the claims and who is cited, the more the map reflects what is actually in the papers rather than a generic reading.

So she attaches the papers, or a notes PDF recording each paper's abstract, claims and citations. She then asks Claude to map the agreements and disagreements, and Claude draws clusters of papers by claim, with tension lines where the camps disagree.